A freelance developer named Tomás has finished both pages of a feature that lets support staff see a shopper's browser. He works alone and has to play both people to find out whether it works.

The Zoom plugin's get-started guide for the Zoom Cobrowse SDK describes a test that one person can run:

1. Open two browsers, or one incognito and one normal window: one for the customer page, one for the agent page.
2. On the customer page, click "Start Support Session" and note the 6-digit PIN.
3. On the agent page, enter that PIN in the iframe that holds Zoom's agent portal.
4. Confirm that the agent sees the customer's browser and that both sides show "Connected".
5. Click "End Session" on either side to terminate.

Before ending, Tomás can also try drawing, masked fields and, if enabled, agent scrolling.